On the wiki of a team building a knitting-pattern converter in Rust, a page called "SDK gripes" has three entries about the `anthropic` crate: one likely bug, one unanswered question and one idea for a helper method. Only the team has ever read it.

All three entries have the same proper destination. The Anthropic Rust SDK has its GitHub repository at https://github.com/anthropics/anthropic-sdk-rust, and opening an issue there is the way to ask a question, report a bug or make a suggestion. The issues page is https://github.com/anthropics/anthropic-sdk-rust/issues.

The team turns each wiki entry into its own issue. In the bug report they mention which crate release they use, a useful detail given that the Rust SDK is in beta and minor releases before version 1.0 can include breaking changes.